**Q: Does Claude Desktop still load its interface from claude.ai when it's set up for a third-party provider? And where do admins configure it?**

It doesn't load from claude.ai. In Claude Desktop on third-party (3P), the web application is bundled inside the desktop app. The two modes compare like this:

| | Standard Claude Desktop | Claude Desktop on 3P |
| - | - | - |
| Web application | Loaded from claude.ai | Bundled in the desktop app |
| Inference | Anthropic API | Your configured provider endpoint, or the Anthropic API |
| Configuration | Admin console at claude.ai | OS-native configuration (MDM-managed or per-user), a bootstrap server, or the claude.ai admin console |

If the Claude API is your 3P provider, deliver the configuration with MDM or a bootstrap server.